**Sanity check, please: is `task_budget: 64_000` as a top-level argument on `client.messages.create` the right way to give Claude a task budget in Ruby?**

No, three things need to change. First, the Anthropic Ruby SDK nests the budget inside `output_config`. Second, the value is a hash holding a `type` and a `total`, and a bare number doesn't match that shape. Third, task budgets are a beta feature, so the request needs the `task-budgets-2026-03-13` beta, and `betas:` is valid only on `client.beta` methods. A 64,000-token budget on Claude Opus 5.6 looks like this:

```ruby
response = client.beta.messages.create(
  model: :"claude-opus-5-6",
  max_tokens: 16000,
  output_config: { task_budget: { type: :tokens, total: 64_000 } },
  messages: [{ role: "user", content: "Refactor this module" }],
  betas: ["task-budgets-2026-03-13"]
)
```